# Two ways to select a platform: Messages API and Agent SDK runtimes compared

Anthropic's Claude Commerce Agents repository (`commerce-agents`) defines a shopping agent and a merchant agent once and runs them on several runtime paths. Two of those paths, the Messages API runtimes and the Agent SDK runtimes, have identical coverage: the Anthropic API, GCP Vertex AI, AWS Bedrock, Microsoft Foundry, and an in-house gateway. They differ in how the platform is chosen. A Messages API runtime receives a client through `client=` on the agent. An Agent SDK runtime receives an environment variable through `options.env`.

| Platform | Messages API runtimes (`client=`) | Agent SDK runtimes (`options.env`) |
|---|---|---|
| Anthropic API | default | default |
| GCP Vertex AI | `AsyncAnthropicVertex` | `CLAUDE_CODE_USE_VERTEX=1` |
| AWS Bedrock | `AsyncAnthropicBedrockMantle` or `AsyncAnthropicBedrock` | `CLAUDE_CODE_USE_BEDROCK=1` or `CLAUDE_CODE_USE_MANTLE=1` |
| Microsoft Foundry | `AsyncAnthropicFoundry` | `CLAUDE_CODE_USE_FOUNDRY=1` |
| In-house gateway | `AsyncAnthropic(base_url=..., auth_token=...)` | `ANTHROPIC_BASE_URL` |

On Vertex AI, Bedrock, and Foundry, the Messages API path uses a platform-specific client class and the SDK path sets a flag to `1`. The gateway is the exception on both sides: it takes `AsyncAnthropic` with `base_url` and `auth_token`, or the variable `ANTHROPIC_BASE_URL`.

Each path has this single place to change, and with nothing set the code calls the Anthropic API. The table serves both agents. The repository's deployment guide writes its examples with the shopping names, and a merchant deployment substitutes `MerchantAgent`, `merchant_agent_sdk`, and `merchant-agent/managed-agents/` one for one.